Finding sign-in codes is a Claude feature on Team and Enterprise plans. A user can have Claude look for a one-time sign-in code in their connected apps, email for example, and Claude then offers the code for the user's approval. Any code located this way remains in the chat and also in any compliance logs. Some organizations don't have the feature, including those that have enabled HIPAA, zero data retention, or customer-managed encryption keys.